# Support thread: "I signed Priya out, but Claude Code is still doing things"

**Marcus (IT):** Twenty minutes ago I called `POST /v1/organizations/users/{user_id}/sign_out` for Priya in our Claude Enterprise organization. It's the beta Admin API endpoint, I used our `write:members` key, and I got 200. Claude Code activity under her name hasn't stopped.

**Dana (platform):** There are four possible explanations. First, any app holding an OAuth token issued for our organization has to sign in again, Claude Code and third-party apps alike. The token almost always dies at once, but it can last up to an hour, and you're inside that window.

**Marcus:** She also belongs to our sister organization.

**Dana:** That's the second one. Our call ends only tokens issued for us. Have the sister organization send the request with its own key. Her `id` is the same there. A token issued to her account instead of an organization can't be ended by this request at all.

**Marcus:** Some of the activity follows GitHub pushes.

**Dana:** Third, then. Routines that run on GitHub events or on a schedule keep starting sessions, and cloud sessions keep running on Anthropic's infrastructure or in our self-hosted environments. Work under way at the time of your call, or starting soon after, might fail, but the session carries on. The **Sign out everywhere** action wouldn't have stopped them either.

**Marcus:** And the fourth?

**Dana:** She may have been halfway through signing in. Such a sign-in can complete during the request or as late as 5 minutes after it. You'd normally check the audit log export or Activity Feed and resend if a later sign-in shows up. Sign-ins to apps such as Claude Code aren't recorded there, so you resend once 5 minutes have passed. They have, so send it again now.